**I've got an agent ID, a session ID and a pile of event IDs in my Go program. Which one ties my tool's output to the call that the Managed Agents agent made?**

An event ID does, and specifically the ID of the `agent.custom_tool_use` event that you're answering. In Claude Managed Agents that event is the agent's request to run one of your custom tools, and its ID looks like `sevt_abc123`. The Anthropic Go SDK takes it in the `CustomToolUseID` field of `anthropic.BetaManagedAgentsUserCustomToolResultEventParams`:

```go
CustomToolUseID: "sevt_abc123", // ID of the agent.custom_tool_use event
```

The session ID has its own place, as the argument after `ctx` in `client.Beta.Sessions.Events.Send`. Check the same event's `evaluated_permission` before replying: confirm an `ask` before running the tool, and never run or answer a `deny`.